For Claude's output files to end up in a particular set of local folders, and for what Claude learns to carry into the next session, begin the Cowork session from a project. Picking the Cowork project in the sidebar is the whole step: the new session opens with the project's instructions in effect and its folders mounted. New files are written to those folders, and the session's learnings go into the project's memory.